For a travel-research agent that compares hotels across several open tabs, a developer has been answering each tab switch with a friendly sentence and a picture of the page. He also wants a way to tell Claude when pressing Enter changed the address.

The browser use tool on the Claude API (`browser_toolset_20260801`) reports tab state, such as tab titles and URLs, through a `browser_state` content block. How it appears depends on the member tool called.

The result of `new_tab`, `switch_tab`, `close_tab`, or `list_tabs` is exactly one `browser_state` block, with no text and no image. His sentence and picture must come out of those results.

Any other member's result may add a `browser_state` block to its text or image. When a `key` call presses Enter and a results page loads, he returns a short text acknowledgment along with a `browser_state` block holding the tab's updated URL.